**Q: Claude was talking with me fine and then went completely silent. Is voice mode broken?**

Before assuming so, run through three checks for Claude voice mode (beta).

First, see whether you have reached your usage limits. Voice conversations count toward the regular limits of your subscription plan, so a spoken session uses up the same allowance as your other chats.

Second, leave voice mode and enter it again. On the web and Claude Desktop, click the "Stop" button in the lower right corner of the chat window, then select the sound wave symbol to restart.

Third, confirm that your internet connection is stable.